**`ANTHROPIC_BASE_URL` and the Anthropic Messages gateway format**

`ANTHROPIC_BASE_URL` is the environment variable that makes Claude Code talk to an LLM gateway in the Anthropic Messages format. Claude Code then calls `/v1/messages`, along with `/v1/messages/count_tokens`, an endpoint the gateway may choose not to offer. Two request headers must pass through the gateway unchanged: `anthropic-beta` and `anthropic-version`. A third, `Authorization`, must also be forwarded unchanged when a claude.ai login is what authenticates the request to Anthropic.